**Two confirmations arrived for one Managed Agents call, an allow and later a deny. Which counts, and does the sender matter?**

In Anthropic's TypeScript reference loop for Claude Managed Agents, the first processed `user.tool_confirmation` decides, whoever sent it, and later ones are ignored:

```typescript
case "user.tool_confirmation":
  if (!states.has(event.tool_use_id)) states.set(event.tool_use_id, event.result);
  break;
```

`states` maps call IDs to their state. Because the sender isn't checked, a script that can use an API key, a Claude API access token or a self-hosted worker's cloud credentials can approve its own call. Keep those credentials out of the script's reach. If that isn't possible, record your user's answer before sending it, and run a call whose permission is `ask` only when your record allows it.